**Do users have to write listener code by hand? I figured the agent had no way to set up alerts on its own.**

The agent can write it for them. In the email-agent demo (anthropics/claude-agent-sdk-demos, TypeScript), a listener is a script that runs when an event occurs, and the designed workflow starts from a plain request such as "Let me know immediately when boss sends urgent emails". The agent uses its Write tool to create a TypeScript file in `agent/custom_scripts/listeners/`, for example `boss-urgent.ts`. The file must export `config` and `handler`:

```typescript
import type { ListenerConfig, Email, ListenerContext } from "../types";

export const config: ListenerConfig = {
  id: "boss_urgent",
  name: "Boss Urgent Watcher",
  enabled: true,
  event: "email_received"
};

export async function handler(email: Email, context: ListenerContext): Promise<void> {
  // filter the email, then call context methods
}
```